**New to this. My agent's activity log shows things like `mcp__github__list_commits`. Where do those names come from?**

They are tools supplied by an MCP (Model Context Protocol) server, with a prefix that matches the key of the server in your config. In the Claude Cookbook observability agent notebook (September 12, 2025, Python Claude Agent SDK), the GitHub server is configured under the key `github`, and its tools appear with the prefix `mcp__github__`. The notebook's runs show these:

- `mcp__github__search_repositories`
- `mcp__github__list_commits`
- `mcp__github__get_commit`
- `mcp__github__get_file_contents`
- `mcp__github__list_pull_requests`
- `mcp__github__pull_request_read`
- `mcp__github__search_issues`

In `ClaudeAgentOptions`, the notebook refers to the server itself, without a tool name: `allowed_tools=["mcp__github"]`. That option only controls permission prompting, and restricting tools takes `disallowed_tools`.